# Symptoms and fixes: a gateway rejects requests from `ant`

When a proxy or gateway sits between the `ant` CLI and the Claude API, begin by adding `--debug` to the failing command, which shows the headers that were sent. Then match the symptom.

**The gateway wants a header that is absent.** Set the `ANTHROPIC_CUSTOM_HEADERS` environment variable, writing each header as `Name: value` on a line of its own:

```bash
ANTHROPIC_CUSTOM_HEADERS="X-Team: docs
X-Environment: staging" ant --debug models list
```

**The variable is set, yet the header never appears.** Check two conditions. The variable requires the latest version of `ant`. On Claude Models on Google Cloud (Anthropic managed), the CLI disregards it, so custom headers are unavailable on that platform.

**The gateway looks for the key in `X-Api-Key`.** `ant` puts the API key in the `Authorization` header. Add a line of the form `X-Api-Key: <key>` to `ANTHROPIC_CUSTOM_HEADERS`, then clear both credential variables so that `Authorization` is not sent alongside it:

```bash
unset ANTHROPIC_API_KEY ANTHROPIC_AUTH_TOKEN
ANTHROPIC_CUSTOM_HEADERS="X-Api-Key: <key>" ant models list
```

**The setup stopped working after `--profile` was added.** `--profile` selects a named profile for one command. With it, requests ignore `ANTHROPIC_BASE_URL`, and they also ignore any `Authorization` or `X-Api-Key` line in `ANTHROPIC_CUSTOM_HEADERS`. The exception is a command to which you pipe a key or token. To keep traffic going through the gateway, give its address with the `--base-url` flag or in the profile's `base_url`.